**What permission lets someone open the Claude Console when we're on Claude Platform on AWS?**

The principal needs the `AssumeConsole` IAM action, and three routes lead to it. `AnthropicFullAccess` allows it, because that managed policy grants `aws-external-anthropic:*`. `AnthropicLimitedAccess` allows it as well, though only under a condition, which is set out in that policy's entry in the AWS Managed Policy Reference. You can also write a custom policy that grants `aws-external-anthropic:AssumeConsole`.

The other three managed policies, `AnthropicReadOnlyAccess`, `AnthropicInferenceAccess`, and `AnthropicSelfHostedEnvironmentAccess`, don't list `AssumeConsole` among their grants.